**Design note: which fields Security posture rules can depend on**

Our detection rules run in a security information and event management (SIEM) system over `org_security_control_attestation_updated` activities from the Claude Platform Compliance API Activity Feed. This note records the fields we build on and the reasons.

*Telling automation from people.* We read `actor.type`, where `system_actor` marks an automatic change. The value of `actor.service` is not used for this, because the fields of these activities can gain new values.

*Unfamiliar values.* An activity stays in the pipeline even when no rule lists its `control`, `action`, or `status`. A future `action` value can record an acceptance, and a filter limited to known values would discard it.

*Identifying a person.* The list of people who manage attestations holds `user_id` values matched against `actor.user_id`. We avoid `actor.email_address`, which reflects the address at the time the activity was recorded.

*Two clocks.* Each activity has a `created_at` from the feed and a storage time of our own, `stored_at`. Most rules select what was stored since their last completed run, as activities can arrive late. The rule for bursts of changes by one person uses both clocks. Its count goes by `created_at`, so it reflects how quickly the person acted instead of how quickly we ingested. That count spans all stored activities, and an alert is raised only when a group includes something stored since the previous run. A late arrival can then complete a burst whose other activities we already had.